**Refusals before any output on the Claude API**

A refusal that comes before any output is a 200 response from the Claude API with `stop_reason: "refusal"` and empty `content`. No blocks were produced, so the application has nothing to keep. Empty does not mean uncounted: the request goes against rate limits, exactly as one refused partway through its output does.

```json
{ "content": [], "stop_reason": "refusal" }
```